**Worked example: following one previewed reply in Claude Managed Agents**

A client has opened a Managed Agents session stream with `event_deltas[]` set to `agent.message`, which turns on live previews (incremental text during generation). The user asks for a summary and the turn completes normally.

The stream first delivers `session.status_running`, then `span.model_request_start`. Next comes the announcement of the message, giving its `type` and `id`:

```json
{"type": "event_start", "event": {"type": "agent.message", "id": "sevt_01abc..."}}
```

The client creates an empty scratch entry for `sevt_01abc...`. Text follows in `event_delta` events:

```json
{"type": "event_delta", "event_id": "sevt_01abc...", "delta": {"type": "content_delta", "index": 0, "content": {"type": "text", "text": "Here is the summary"}}}
```

The scratch buffer is keyed by `(event_id, index)`, so the client appends `delta.content.text` under `("sevt_01abc...", 0)` and displays "Here is the summary". Later deltas for that key extend the running text.

Neither preview event has an `id` or `processed_at` of its own. The only identifier in them belongs to the event being previewed, and it is one value throughout: `event_start.event.id`, each `event_delta.event_id`, and the `id` of the final event all read `sevt_01abc...`.

Once the model request finishes, the buffered `agent.message` arrives. The client finds its scratch entry by that `id`, throws the accumulated text away, and renders the content of the message. `span.model_request_end` comes last. This technique is called accumulate-and-reconcile, and on a normal turn it can rely on a fixed order: `session.status_running`, `span.model_request_start`, `event_start`, the `event_delta` events, the buffered `agent.message`, and `span.model_request_end`.